**Q: I've always assumed most small business owners are simply resistant to AI. Does Anthropic's survey data back that up?**

No, it points the other way. Before launching Claude for Small Business, its Claude Cowork plugin for small companies, Anthropic surveyed small business owners, and 81% said they were open to new AI tools. Their top pain point was employees being unsure how or when to use those tools. Lina Ochman, Anthropic's Head of U.S. SMB, reported these figures in a September 10, 2026 article. She presented them as evidence that AI fluency, meaning the ability to understand and use AI well, was a barrier to adoption, and she wrote that the Claude SMB Tour workshops later confirmed it.